**Usage showed output tokens on a stream that ended in `"refusal"`. Is that a billing bug?**

I figured a blocked Claude response wouldn't cost anything, since we never got a usable answer. The final `message_delta` event still reported `"usage":{"output_tokens":18}`.

**Answer:** It isn't a bug. When a safety classifier stops a Claude API stream partway through, you pay for the input and for the output that was generated up to the stop. Discarding the partial text in your app, which is the right way to handle it, doesn't change the charge.

This rule is about refusals that happen mid-stream, after some output exists. A refusal that comes before any output is a separate case, covered under refusals and fallback pricing.